Keeping source code closed does not stop a developer from listing a Model Context Protocol (MCP) server publicly. What matters is public reach: either people can install it from a public place, such as npm or a public Docker registry, or they can access it directly, as with a remote server that is not limited to private networks. Meeting just one of those tests is enough to publish metadata to the MCP Registry (in preview), whether the server is open source or closed source.